A terminal agent should display status notes, tool names and answers while ignoring blank blocks. In the Anthropic Python SDK, the values come from `block.thinking`, `block.name` and `block.text` respectively, selected by `block.type`. Blank thinking blocks fall through because of the guard on the first case:

```python
for block in response.content:
    match block.type:
        case "thinking" if block.thinking:
            print(f"Status: {block.thinking}")
        case "tool_use":
            print(f"Calling: {block.name}")
        case "text":
            print(block.text)
```

The status notes are progress updates. They have text when the Claude Messages API request, on a supported model such as Claude Opus 5.6, sets `thinking.display` to `"updates"` and sends the `thinking-display-updates-2026-08-18` beta.